Sometimes the only number needed is how long one shape of Claude API request takes, and starting the whole application to get it would be more than the question calls for. The claude-api skill covers this one-off case with a standalone script in its `latency-optimize` workflow, the workflow for shortening the wait per completed task. That script is the probe, `latency_probe.py`, located under `shared/latency-optimization/`. The workflow's rule on spending still applies to any measurement: nothing billed runs without the user's yes, and a budget the user named covers only the runs inside it.